**I leave agent view open in one tab and work in another. Can I tell whether anything needs me without clicking over?**

Check the tab title. As long as agent view, Claude Code's research-preview screen for background sessions, is open, the terminal tab title carries the number of sessions awaiting your input. With two waiting, it reads:

```text
2 awaiting input · claude agents
```

When no session needs input, the count drops away and the title is simply `claude agents`. The count appears in the title only while agent view is open, so leave `claude agents` running in that tab.